**Desktop extensions: audit and revocation**

Desktop extensions are local MCP servers, packaged with MCPB (MCP Bundles), that run on a user's device inside the Claude desktop app with that user's permissions. They come with two forms of organizational oversight. Enterprise organizations get full audit capability for them, and administrators can revoke a desktop extension.